**Turning off a federation rule in one workspace**

An organization administrator who wants a workload identity federation rule to stop being enabled for a particular workspace sends an HTTP DELETE to the address of that rule and workspace pair:

```
DELETE /v1/organizations/federation_rules/{federation_rule_id}/workspaces/{workspace_id}
```

In the Claude API this operation is called Remove Federation Rule Workspace, and it is in beta. It authenticates with an `org:admin` OAuth access token and rejects Admin API keys.